A network engineer has been asked to host an experiment with the long-horizon coding agent demo from AWS re:Invent 2025. She wants it inside a private network that already exists, with permissions landing on the identity that the agent's container runs under.

In the archived anthropics/riv2025-long-horizon-coding-agent-demo repository, two CDK context variables (deploy-time settings for the stack) control this. `vpcId` tells the stack to use an existing VPC. When it is left unset the stack creates a new VPC, a default that the Developer Onboarding Guide marks "don't do this". `agentCoreRoleName` has no default: it is required, and its value must be `claude-code-agentcore-role`, the IAM role of the container.

She does not have to pass the two by hand. This command supplies both correctly:

```bash
make deploy-infra
```